`chat_cowork_unified_metrics` is an object on member, skill, and connector rows in the Analytics API that reports activity in the new unified Claude experience on Enterprise plans. It has two parts: `chat`, for chat activity, and `sessions`, for cloud sessions and the Cowork desktop app. Separately, daily summaries add daily, weekly, and monthly active user counts for the experience, for example `chat_cowork_unified_daily_active_user_count`.